**Common mix-ups: four Claude Platform features that involve "sessions"**

**Mix-up 1: using the `ant` CLI to read Claude in Chrome sessions.** The command `ant beta:sessions connect`, added in version 1.32.0 on September 10, 2026, attaches a terminal to a Claude Managed Agents session. From there a developer follows the session live, sends messages, and allows or denies tool calls that await approval. Claude in Chrome transcripts come from a different place: the Compliance API's local session endpoints, which began returning them on September 18, 2026, under the `product_surface` value `claude_in_chrome`.

**Mix-up 2: requesting a new credential for Chrome transcripts.** The September 18 release worked with an existing Compliance Access Key and the `read:compliance_user_data` scope. It was a beta for Claude Enterprise organizations.

**Mix-up 3: reading `--web` as a link to the hosted Claude Console.** With that flag, `ant beta:sessions connect` serves the Console's session viewer locally, and the Managed Agents session opens in that viewer in place of the terminal.

**Mix-up 4: taking the `auto` permission policy to mean "allow everything".** When Claude Managed Agents gained `auto` on September 10, 2026, it came with three possible outcomes per call. The server evaluates each agent or MCP tool call and runs it, denies it, or pauses for the developer's approval. A session under `auto` can therefore still be waiting on a person. To learn how a particular call was judged, read the `evaluation` field that `agent.tool_use` and `agent.mcp_tool_use` events report next to `evaluated_permission`.